# Eligibility checklist for plugins new to a Claude Tag Bundle

Use this list before putting a new ID into a Bundle's `plugin_ids` field (`pluginIds` in Java, `PluginIds` in C#, `pluginIDs` in PHP, `PluginIDs` in Go) through the Claude Tag API, a beta for Claude Enterprise organizations only. Candidate IDs come from the paginated Plugins API, which is unavailable to organizations with HIPAA readiness enabled.

Only plugins that the Bundle doesn't hold yet are tested. One failure rejects the whole update with `400` and `plugin_not_available`, and none of it is stored.

**Where the plugin comes from**

- [ ] It belongs to your organization or is published by Anthropic. A member's own plugin is never eligible.
- [ ] If it comes from a marketplace that Anthropic publishes, your organization hasn't hidden that marketplace.
- [ ] Where required, the marketplace has been added or the plugin approved in claude.ai. Some plugins from Anthropic's marketplaces need this first.
- [ ] Content scanning isn't withholding it.

**How your organization has configured it**

- [ ] No group of members has an installation setting of its own for it.
- [ ] No administrator has marked it `not_available`.
- [ ] If it lacks an organization-wide setting, no administrator has made `not_available` the default of its marketplace.
- [ ] Skills are not turned off in claude.ai. This box doesn't apply to plugins that Anthropic publishes for Claude Tag.

**Two cautions**

Seeing `not_available` on a plugin doesn't prove that it is blocked. The value also appears when nobody has chosen a setting, and in that case the addition is allowed.

Ticking every box isn't a guarantee either, because organizations with restricted changes might be unable to add plugins at all.